**I want an actual JSON `null` in my request, but leaving the field empty in Go just removes the key. What's the trick with Anthropic's Go library?**

An unset optional field or zero struct is omitted, so `null` has to be requested with a helper. The Anthropic Go SDK has two, chosen by field type. Where the field is a `param.Opt[T]` (the wrapper for most optional primitives), assign `param.Null[T]()`. Where it is a struct `T`, assign `param.NullStruct[T]()`. In this illustration, `p` has an optional string `Name` and a struct field `Point`:

```go
p.Name = param.Null[string]()       // serializes as null
p.Point = param.NullStruct[Point]() // serializes as null

param.IsNull(p.Name)  // true
param.IsNull(p.Point) // true
```

`param.IsNull` detects both kinds.